# Worked Example: Preparing a Product Launch with Claude Artifacts

Priya manages a launch at a company on Claude's Enterprise plan. Her organization's Owner, who chooses which artifact kinds are on under that plan, has enabled the ones she needs. An artifact is a work product that Claude makes in the conversation and opens beside the chat.

**The screens.** Priya asks for the sign-up flow. Claude Design lays out the screens as artboards in her company's design system, and she adjusts one by hand. She began from a conversation, though Claude Design also starts from the list of artifacts, or from Design in the sidebar for people who have it.

**The brief.** For the launch plan she uses Claude Docs and shares it. Her teammates read it, leave comments and edit it in place with Claude.

**The deck.** Claude Slides produces the presentation, which Priya presents in Claude. For a colleague who works in Google Slides she exports it there. Downloading it as PowerPoint or PDF was also possible.

**The walkthrough.** Claude Motion creates an animated product walkthrough that she downloads as an MP4 file. Motion also makes animated explainers and charts. It is in beta, on Team and Enterprise plans.

**The numbers.** After launch she asks for a dashboard. Claude Data, available on paid plans, builds one from her data, and each chart states when its data was last refreshed.

**Revisions.** A week later Priya finds everything in the Artifacts tab in the sidebar. She can ask Claude to change any of the five items. The design, doc, deck and dashboard can also be edited directly, as can sheets and boards.